**Q: Which Prometheus queries pull Claude Code cost and token totals for the ROI guide's automated report?**

Three queries appear in `fetch-claude-metrics.sh`, the example reporting script in the Claude Code ROI guide (`anthropics/claude-code-monitoring-guide`):

```
sum(claude_code_cost_usage_USD_total)
sum(claude_code_token_usage_tokens_total{type="input"})
sum(claude_code_token_usage_tokens_total{type="output"})
```

The first gives total cost and fills the variable `TOTAL_COST`. The other two read the same metric, `claude_code_token_usage_tokens_total`, and differ only in the `type` label: `"input"` fills `INPUT_TOKENS` and `"output"` fills `OUTPUT_TOKENS`. In the script, each query sits inside a double-quoted `curl` URL for `http://localhost:9090/api/v1/query`, so the label's quotes are escaped there, as in `{type=\"input\"}`.